A trainer at a corporate legal department is preparing a short session for compliance analysts who will start researching facts from Claude. He needs an exact list of the operations that the new add-on for their Epiq AI work offers.

The Epiq AI plugin for Claude provides five tools, which are the named operations the plugin makes available:

- `list_collections`
- `list_my_accounts`
- `list_projects`
- `search_documents`
- `search_entities`

For his slides, the names sort into two groups. Three begin with `list_` and refer to collections, accounts and projects. Two begin with `search_` and refer to documents and entities. The plugin's Claude marketplace listing gives its purpose as accelerating fact research in legal and compliance matters by surfacing Epiq AI™ project and matter information directly in Claude.